In a catalog of 200 tools, perhaps four are called far more often than the rest. A developer using the Claude API tool search tool, which loads tools only after Claude finds them by searching, should keep that handful available from the outset. The guideline covers the 3–5 tools with the heaviest use: omit `defer_loading: true` from their definitions so that they remain non-deferred.